# Timeline of an Embedded Zoom Meeting

This sequence traces one illustrative meeting embedded with the Zoom Meeting SDK, using calls and events from the Embed Meetings guide in the Zoom plugin for Claude (Anthropic's knowledge-work-plugins repository). The `client` is a Component View client, the kind that renders a meeting inside a DOM element.

**Joining.** The guide's quick start joins with four fields. Its longer example also supplies `password` and `userEmail`.

```javascript
client.join({
  sdkKey: 'YOUR_SDK_KEY',
  signature: 'YOUR_SIGNATURE',
  meetingNumber: 'MEETING_NUMBER',
  userName: 'User Name',
});
```

**Connecting.** A listener registered with `client.on('connection-change', ...)` reads `state` from its payload. The guide's example logs "Connected to meeting" when the state is 'Connected'.

**People arriving and speaking.** The 'user-added' event marks a user joining, and 'active-speaker' delivers a payload containing `userId`.

**Changing the layout.** Code can switch the view with `client.changeView()`, passing 'speaker', 'gallery' or 'ribbon'.

**Interruptions.** The connection state can read 'Reconnecting', which the example logs as "Reconnecting...". SDK errors arrive through the 'error' event.

**A participant leaving.** The participant's side calls `client.leaveMeeting()`. The event that the guide uses for a user who left is 'user-removed'.

**The end.** Only the host may call `client.endMeeting()`. The example treats the 'Closed' connection state as the meeting having ended, logging "Meeting ended" and calling `handleMeetingEnd()`. In Client View, the SDK's full-page alternative, a departing user is redirected to the `leaveUrl` that was specified in `init()`.